**Changing Claude's instructions partway through a conversation**

Suppose an agent on the Claude API leaves plan mode and Claude may now edit files. Rewriting the top-level system prompt would risk invalidating earlier thinking on models with preserved thinking, including Claude Sonnet 5.6 and Claude Fable 5.2, so that prompt is sent unchanged each time. The new instruction is appended instead:

```json
{
  "role": "system",
  "content": "Plan mode is off. You can edit files."
}
```

Claude reads this as an instruction from you, the operator. The mechanism is the `role: "system"` message, and it works only on a model that accepts system messages.